**Eval format for a Claude application**

The format of an eval for a Claude application (its input examples, the runner that feeds them to the app, and the grader that scores outputs) is not prescribed. No eval framework has to be adopted, the repository does not need restructuring, and inputs do not have to follow a particular schema. The runner is usually a plain Python script, though it can be a CLI, a pytest suite, or whatever suits the stack. The eval is fitted to the codebase as it is already structured.